**After a cleanup, one of my response classes triggers a schema validation error in the Claude Java SDK, though it compiles fine. What should I check?**

Check whether the class still yields a property. Every class used in a structured outputs JSON schema must define at least one, and the Claude Java SDK gives a validation error when no field or getter can produce one. Four situations lead there:

- The class has no fields or getter methods.
- Every `public` member carries `@JsonIgnore`.
- Every non-`public` member lacks `@JsonProperty`.
- A field has a `Map` type, which produces an empty `"properties"` field.

This class fails, since one member is ignored and the other is non-`public` with no annotation:

```java
static class Ticket {
    @JsonIgnore
    public String label;

    private int priority;
}
```

Adding `@JsonProperty` to `priority`, or removing `@JsonIgnore` from `label`, gives it a property.